**How `BetaNavigationRefused` and `BetaDialogDismissed` reach Claude**

`BetaNavigationRefused` (a blocked navigation) and `BetaDialogDismissed` (a dismissed native dialog) go in a driver's `state_changes`, but the API doesn't define them as state changes. The beta browser toolset in Anthropic's Python and TypeScript SDKs therefore turns them into text placed outside the `browser_state` block. All refused navigations collapse into one line that names no URL. The first three dismissed dialogs get a line apiece, and any further ones are reported as a count.